When nobody has named the material lot behind a supplier-caused defect, the claude-for-manufacturing plugin's rule is to widen the scope and never to narrow it. The `supplier-quote-request` skill keeps working in degraded form and explains why the wider scope was necessary. This behavior is set by the supplier-caused flag contract, which carries the finding over from `root-cause-capa`, and it applies whenever the payload lacks `lot_number`.